**The @ and / characters in the Claude Code prompt**

`@` and `/` each trigger a shortcut in Claude Code, Anthropic's AI coding agent. Typing `@` followed by Tab autocompletes file paths, which helps when you point Claude at a file. Typing `/` and then pausing displays every command, so it serves as the full command list. Both belong to a small set of daily shortcuts that also includes Shift+Tab for permission modes, Ctrl+C to stop mid-task and Esc twice for the rewind menu.